Greenhouse sensor readings live on a grower's own server, and the agent that plans watering needs them. The developer can fetch a reading but doesn't know how to hand it back.

Custom tools in Claude Managed Agents (beta) cover this. The session emits `agent.custom_tool_use`, which contains the tool's name, its input, and an `evaluated_permission` outcome. If the call is allowed, the app runs the tool in its own system and replies with `user.custom_tool_result`. In Python, with `call_tool` standing for the app's own function:

```python
client.beta.sessions.events.send(
    session.id,
    events=[
        {
            "type": "user.custom_tool_result",
            "custom_tool_use_id": event.id,
            "content": [{"type": "text", "text": call_tool(event.name, event.input)}],
        },
    ],
)
```

The ID of the `agent.custom_tool_use` event goes in `custom_tool_use_id`, which ties the result to its call. Java spells that parameter `customToolUseId`, PHP `customToolUseID`, and C# and Go `CustomToolUseID`.